**Files API as a PDF source**

The Files API stores an uploaded PDF and gives it an identifier, `file_id`, which a `document` content block in the Claude Messages API can then reference. It suits two cases: a PDF that will be used repeatedly, and a developer who wants to avoid the overhead of base64 encoding. Availability depends on the platform. Amazon Bedrock and Google-managed Claude Models on Google Cloud accept base64 sources only, and Microsoft Foundry needs a Hosted on Anthropic deployment for `file_id` sources.